Only one job falls to the application when the Claude Messages API summarizes a conversation automatically: add the returned response to the message list for the following request. Noticing the trigger, writing the summary, wrapping it in a `compaction` block and carrying on with the reply all run on the server. This division of labor describes threshold compaction, a beta feature.